# Decision Guide: What to Ask Claude Tag and What to Handle Yourself

Claude Tag lets you tag Claude in from Slack to run a task in a thread. Some needs are met by you or by your systems rather than by wording in the request.

**Does the request contain something personal?** Use a DM. In a channel, assume that everyone can read the thread, including Claude's checklist and results.

**Should a colleague outside the channel follow the thread?** Send the invitation yourself. Adding people to a channel is something Claude can't do, and it doesn't control whether a person it mentions is notified. Slack's offer to invite or notify a non-member is tied to messages that a user types, so it never applies to what Claude posts.

**Do you want a broadcast to everyone?** Claude never pings @channel, @here or @everyone, so don't build a task around one of those. For a defined audience such as an on-call rotation, ask Claude to notify the Slack user group.

**Is there an action that Claude must not take?** Choose the mechanism by how firm the limit is:

| Need | Where it goes |
| :- | :- |
| Guide how Claude does the work | Constraints written in the task |
| Block an action | Controls outside the conversation, such as repository permissions, branch protection rules and required checks |

A written constraint steers Claude without restricting it. Your message becomes part of Claude's working context, and content there can be forgotten or overridden.